**I run a small shop on Square and a friend told me the Square plugin for Claude is read-only, so basically it just shows my sales. Is that right?**

That doesn't match how the Square plugin is described in its Claude marketplace listing. Viewing is part of it: the listing says the plugin opens Square's commerce platform so users can view transaction data, track inventory, and analyze sales patterns. It also names two activities that go beyond looking at records, which are managing customer profiles and processing payments. So, by the listing's account, the Square plugin covers five areas of Square's commerce platform: transactions, customer profiles, inventory, payments, and sales patterns.